Three co-authors of a Model Context Protocol (MCP) proposal are debating tactics. One believes backing from the Core Maintainers would be a fast lane compared with their Working Group. Another fears only the group's lead will be allowed in the room when the proposal comes up.

SEP-3398, the MCP release cycle proposal accepted 2026-10-14, settles both points. SEPs sponsored by a Working Group and SEPs sponsored by the Core Maintainer group follow the same queue, the same review schedule and the same acceptance requirements, so switching sponsors brings no separate lane.

Authors also attend. When a SEP is selected for discussion, the release manager, who coordinates the release cycle, invites all SEP authors to the Core Maintainer meeting. The invitation also goes to the Working Group lead or the designated Core Maintainer, depending on the sponsorship path.